An accessibility-audit agent crawls a client's site, tests pages, and writes up findings over many tool calls. On Claude Opus 4.6, its developer tracked token use in his own code and halted the run at a threshold, which sometimes happened before the write-up. The model never knew how much room it had.

While migrating to Claude Opus 5.6, he can try a task budget. This beta feature tells the model how many tokens it has for a full agentic loop, meaning the whole multi-step run. Messages API requests that use it must send the `task-budgets-2026-03-13` beta header.

Trying task budgets is a recommended change for code that comes to Claude Opus 5.6 from Claude Opus 4.8, 4.7, 4.6, 4.5, or 4.1, so the audit agent's starting model qualifies.